**Q: I'm trying the TRES Finance plugin for Claude Code for the first time. Once Claude has worked out which rollup rules to suggest, what will I actually see in the chat?**

You should see a numbered markdown table. A rollup rule consolidates repetitive sub-transactions into one aggregated entry per day or month, and Step 3b of the plugin's tres-rollup-rules skill tells Claude to list each proposed rule on its own row so that you can approve by number. The columns are `#`, Rule Name, Wallet (id), Asset / Platform, Direction, Filter, Volume (sub-tx / tx), Interval and Validated Impact.

The skill also gives a priority hint based on volume: HIGH for more than 1000 sub-transactions, MEDIUM for 200–1000, and LOW for fewer than 200.